Cash burn, headcount vs. plan, forecast variance and budget vs. actuals are among the performance questions that a finance team can put to Claude about its Cube data. Two breakdowns are also covered: operating expenses (opex) by department, and revenue and margin by product. These analyses come from the Cube MCP server, the integration behind the Cube Software entry in the Claude marketplace.